An architecture studio on Claude Enterprise keeps floor-plan PDFs, site photos and cost spreadsheets in its claude.ai projects. One of its developers wants to copy those uploads into the studio's own archive.

In the Compliance API, such uploads appear in the List project attachments response with `type` set to `project_file`. That type covers file uploads such as PDFs, images and spreadsheets, and the content comes from the Download file content endpoint. The developer passes each entry's ID to that endpoint, using a Compliance Access Key with the `read:compliance_user_data` scope.

The IDs carry one of two prefixes. They start with `claude_file_`, or with `claude_proj_file_` when the project belongs to the new projects experience, where a project is one ongoing conversation that Claude coordinates. An archive filter that accepted only `claude_file_` would therefore miss those newer uploads.